**OpenTelemetry in the Claude Agent SDK**

OpenTelemetry (OTel) is native to the Claude Agent SDK. The SDK shares its runtime with Claude Code, and that runtime exports OTel metrics and events once telemetry is enabled. Enabling it is optional and is not a required step in a port from the OpenAI Agents SDK, because the agent runs identically with telemetry on or off.